**Can I point Claude Managed Agents webhooks at `http://localhost` while developing? And will I get every event by default?**

No to both. The URL has to be HTTPS, on port 443, with a hostname that resolves publicly, which rules out `localhost` and plain HTTP.

Events are opt-in as well. When you register the endpoint you choose a list of `data.type` values, for example `session.status_idled`, and only those types are sent to it.

Registration for this beta feature happens on the Webhooks page of the Claude Console, at `platform.claude.com/settings/webhooks?workspace=default`. An endpoint belongs to exactly one workspace, so check the workspace picker and select the right one before creating it.